Bedrock's list for compaction and preserved thinking is short. Through the Messages API on Amazon Bedrock, the beta covers Claude Fable 5.1, Claude Opus 5.5, Claude Sonnet 5.5 and Claude Haiku 5.5, and nothing else. On those models, thinking blocks in turns kept after an API-written summary can stay valid when the feature's conditions hold. Five models supported on the Claude API are missing here: Claude Fable 5.2, Claude Opus 5.6, Claude Sonnet 5.6, Claude Mythos 5.2 and Claude Mythos 5.1.